**Leftover Anthropic credentials after a move to Google Cloud**

A pipeline that once authenticated directly to Anthropic is switched to Claude Models on Google Cloud (Anthropic managed), but its old credentials remain. In the `ant` CLI any one of them beats the Google Cloud settings, so all must go. On the command line, drop `--api-key-stdin`, `--auth-token-stdin` and `--profile`. In the environment, unset `ANTHROPIC_AUTH_TOKEN`, `ANTHROPIC_API_KEY` and `ANTHROPIC_PROFILE`. Anthropic's Workload Identity Federation variables need unsetting too: `ANTHROPIC_IDENTITY_TOKEN`, `ANTHROPIC_IDENTITY_TOKEN_FILE`, `ANTHROPIC_SERVICE_ACCOUNT_ID`, `ANTHROPIC_ORGANIZATION_ID` and `ANTHROPIC_FEDERATION_RULE_ID`.